**Briefing: working with models and generated types in anthropic-sdk-python**

Most of Anthropic's Python SDK is generated from the OpenAPI spec, with hand-written helpers on top. The repository's CLAUDE.md tells contributors to prefer the generated types to hand-written copies.

*Finding the types.* The packages `types/` and `types/beta/` re-export almost every generated model and param, so several names can usually come from one line:

```python
from ...types.beta import BetaMessage, BetaStopReason
```

A contributor reaches into a deeper module only when the parent does not export the name, as with `ParsedBetaMessage`, or when importing the parent would create a cycle.

*Staying in step with the spec.* Two techniques make a spec change visible. A helper declares the concrete generated param type as its return type, for example `to_dict() -> BetaToolParam`, which turns a spec change into a type error. A list is derived from the generated types and pinned with a tripwire test, meaning a test that fails when code generation adds something the list misses. The guide points to `test_binary_media_types_track_generated_api_types` as the pattern. Discriminated unions follow the generated models and are marked with `UnionDiscriminator`.

*Defining new data.* Any structured data is a `BaseModel` from `anthropic._models`, and that includes records that are internal only. `@dataclass` is not used.

*Holding data that has not been validated.* `construct()` skips validation, so `BaseModel.construct()` does this job. Contributors are told not to write a second, lenient copy of a model for the purpose.